Going from a prototype to deployed agents in days is what Anthropic claims startups can do with one of its products. A startup uses it to create production agents of its own, drawing on tool use, code execution, and MCP (Model Context Protocol). The product, which Anthropic presents to founders on the Claude Startups page, is Claude Managed Agents.